**For classification I like dialing randomness right down. If `temperature` is off limits on Claude Sonnet 5, can I fall back on `top_k`?**

That fallback fails the same way. Claude Sonnet 5 (`claude-sonnet-5`) answers with a 400 error when a request sets any of these three sampling parameters:

- `temperature`
- `top_p`
- `top_k`

One of them is enough to trigger the error, so swapping one for another doesn't get you around it. Remove all three from requests that target Claude Sonnet 5. If your classifier shares request-building code with other models, check that no default value for these parameters gets attached to the Claude Sonnet 5 calls.